**Q: We want Anthropic's whole API, but we'd like the bill and the logins to go through AWS. A colleague says Claude Platform on AWS does exactly that. Is she right?**

She is. Claude Platform on AWS gives you access to the full Anthropic API, while AWS handles billing and sign-in. Anthropic's webinar "Enterprise Transformation with Claude on AWS: Paths to Production" describes it as "Built for teams that want frontier developer features from day one."

The same webinar lists it separately from Claude on Amazon Bedrock. In that other option, Claude is served by AWS, so AWS stays the sole data processor. Claude Platform on AWS is the one that the webinar defines by full Anthropic API access combined with AWS billing and sign-in.